**Q: Does the Docker version matter for the self-hosted Claude Managed Agents Compose stack? I figured a port on loopback is always private.**

The version matters, and you should run Docker Engine 28.3.3 or later. The Docker Compose stack publishes port 8400, the server's API port, on the Docker host's loopback address, `127.0.0.1`. Under some earlier Docker Engine releases, machines on the host's local network can reach a port that is published on loopback, so the assumption that loopback is private doesn't hold there.

If you do want the port published on another address, choose it deliberately by setting `CMA_PUBLISH_ADDRESS` in the stack's `.env` file.